**Q: I assumed that trying a beta we haven't been granted would give a permission error. The Claude API sent a 400 instead. So it's a typo in my header?**

It might be, but the 400 does not prove it. The Claude API returns 400 `invalid_request_error` in two cases: when the `anthropic-beta` value does not exist, and when it exists but is not enabled for your organization. Both produce this identical message:

```
Unexpected value(s) `<value>` for the `anthropic-beta` header.
```

Because the wording is the same, the text cannot tell you which case you hit. Check both: compare the value character by character with the beta name you meant, and confirm that your organization is enabled for it. The error is not retryable.